**If a job loops overnight, is my spend limit the most I can lose?**

*I set a $1,000 monthly limit on Claude Models on Google Cloud (Anthropic managed), so the worst case is $1,000, right?*

No, the total can end up higher. Recent usage can take a few hours to count toward spend, so a looping job's requests can keep succeeding for a while after you pass $1,000. You pay for those requests too. The same delay applies to the monthly spend cap that comes with the Start, Build, and Scale usage tiers.

Spend is also counted at list prices, before discounts. If you have a discount, the figure compared with your limit is the undiscounted one. Set the limit below your true ceiling to leave room for the delay.